**Code review question: my colleague detects Claude API refusals by testing whether `category` has a value. Looks reasonable to me. Approve?**

Ask for a change. That test misses any refusal that maps to no named category, because such a refusal has `null` in both `category` and `explanation`. The field to branch on is `stop_reason`, which is `refusal` for a declined request. In Python:

```python
if response.stop_reason == "refusal":
    print("Sorry, we couldn't answer this request.")
```

The message in that snippet is the application's own, and it has to be, since `explanation` may offer nothing to display. A retry loop that waits for the two fields to get values won't help either: they stay `null` on a retry.